Writing types by hand for an event-ticketing dashboard, a TypeScript developer modeled a venue's approval as one boolean and then found nested objects in the real response.

On Claude Platform, a customer's Enterprise Frontier Safeguards (EFS) status lives in the `programs.efs` object on their user profile, which the API reference describes as `user_profile_efs_program` on `user_profiles`. It has two levels with two vocabularies. The overall `status` is `pending`, `active`, or `rejected`. The `features` object says what the approval covers, and each feature has its own `status` of `active` or `inactive`. An approved profile retrieved with `GET /v1/user_profiles/{id}` shows:

```json
{
  "status": "active",
  "features": {
    "data_retention_exemption": { "status": "active" },
    "cmek": { "status": "active" },
    "storage": { "status": "active" },
    "human_review_exemption": { "status": "active" }
  }
}
```

The dashboard needs a three-value type for the outer `status` and a separate two-value type for features, since only `active` appears in both.